**`compact_20260112`: the settings and platforms that threads accept**

`compact_20260112` works on a Claude message thread (beta, `thread` parameter) under two conditions: `pause_after_compaction` is `true`, and the edit has no `instructions`. Because `pause_after_compaction` defaults to `false`, you have to set it yourself. No other form of compaction at a token threshold is supported, and the API answers other forms with a 400 error. The supported form is available on the Claude API, Claude Platform on AWS, and Claude in Microsoft Foundry.